A consultant reviewing the Claude for Manufacturing plugin for a client wants to find where the bulk of a CAD parameter sweep is spelled out, from agreeing the batch size to writing up the results.

For the `design-space-explore` skill, that guidance is in `reference/variant-generation.md`, which the skill uses for Steps 3 to 7. It covers three things: confirming the variant plan, generating the variants and producing the manifest.

Each part carries a rule in the skill. The plan means parameters, ranges and the resulting count, and nothing generates until the engineer confirms it, since five parameters at five values is 3,125 variants. During generation in Autodesk Fusion, a failure to regenerate at a range extreme is expected and is reported per variant without aborting the batch. The manifest has one row per variant and keeps failed or skipped variants.